Spend concentration is a view in the Claude Enterprise Analytics dashboard that shows whether spend is even across an organization or carried by a smaller number of members. It pairs with the Usage page in Organization settings, which lists month-to-date spend for each member beside that member's spend limit status. Read together, the two tell an Owner or Primary Owner of an organization on usage-based billing how spend is spread and who the members carrying it are.